**404 `Tunnel not found` and other 404s in MCP tunnel setup**

When setup for a Claude Enterprise MCP tunnel logs 404 with `Tunnel not found`, compare your tunnel ID with the one on the tunnel's page in claude.ai. Correct yours if they differ. If they match, the setup token belongs to another tunnel, so run setup with a new token. A 404 with any other message calls for images that passed release verification and a check that any forward proxy passes the `anthropic-beta` header.